**I thought Claude Code's "Chrome on by default" option only affected the command line. Does the VS Code extension respect it?**

It does with Claude Code v2.1.287 or later. On those versions the global config key `claudeInChromeDefaultEnabled`, stored in `~/.claude.json`, also applies to sessions in the VS Code extension. When the key is `true`, extension sessions connect to the browser as they start. When it is `false`, or when you've never set it, a session connects once you type `@browser`.

So if you'd rather not type `@browser` each time, check that you're on v2.1.287 or later and set the key to `true`.